While building an admin screen for a fleet-tracking product, a developer needs to decide which inputs on the "edit saved login" form stay editable and which are greyed out.

The rules for vault credentials in Claude Managed Agents (beta, header `managed-agents-2026-04-01`) give the split. A vault stores an end user's third-party credentials, and an existing credential accepts updates to three things:

- its secret values
- `display_name`
- `injection_location`, on environment variable credentials only, which sets whether the secret is substituted into request headers, the request body or both

Four structural fields are locked after creation: `mcp_server_url`, `secret_name`, `token_endpoint` and `client_id`. Changing any of them means archiving the credential and creating a new one, so the form should offer a "replace" action there. Archiving frees the credential's key (`mcp_server_url` or `secret_name`) for the replacement, while creating a duplicate of an active key in the vault returns a 409.